After every customer message, a furniture store's support bot deletes the oldest exchange to hold the chat at twenty turns. On Claude Sonnet 5.6, the developer now sees 400 errors.

That model has preserved thinking on the Claude API, so altering history can invalidate later thinking blocks and fail the prefix check. When your own code cuts older turns, or swaps them for a summary it wrote, do one of two things: strip the thinking from the turns you keep, or send `"drop_block"`.

The sliding window is also the wrong rhythm. Every fresh cut invalidates the kept turns' thinking once more, so trimming on each request repeats the damage constantly. Cut seldom, and take a large piece when you do. If old tool results, such as order lookups, are what you want gone, clear them with context editing instead.